**Architecture decision record: ticket triage on Claude Managed Agents**

*Status: accepted, July 28, 2026.* The triage service creates one Managed Agents session per ticket, and the agent hands parts of the work to subagents that run in session threads. Every capability below shipped on July 22, 2026.

**Decision 1: start work at creation.** The service sends the ticket text as a `user.message` event and the goal as a `user.define_outcome` event in `initial_events` on `POST /v1/sessions`. A non-empty list starts the agent loop in that call, which removes our separate send-events request. *Constraint:* the list holds up to 50 events of those two types.

**Decision 2: set effort on the agent.** The `effort` level is passed inside the `model` object when the agent is created.

**Decision 3: choose the update mode by caller.** The `version` field became optional on agent updates. Our editing interface supplies it, because two engineers may edit at once and optimistic concurrency returns a 409 error on a mismatch. The reset script omits it, so its update applies unconditionally. *Consequence:* a reset is not stopped by a concurrent edit.

**Decision 4: receive lifecycle changes by webhook.** Webhooks gained four `environment.*` and three `memory_store.*` event types. The service subscribes to them and drops the jobs that polled environments and memory stores.

**Decision 5: preview one subagent on demand.** When an operator opens a subagent panel, the client connects to `GET /v1/sessions/{session_id}/threads/{thread_id}/stream` with `event_deltas[]`, the query parameter that the session-level stream also accepts, and shows text as it is generated. *Constraint:* that connection previews its own thread only, so switching panels means reading a different thread's stream.